**Reconciling Claude spend figures with an invoice**

When checking Claude spend against an invoice, a mismatch is possible if the spend has been grouped by project tag. Three places give figures that are expected to track the invoice closely: spend reports exported from the analytics dashboard, Analytics chat and the Analytics API. Someone who needs list price alongside discounted price can get both from the cost and usage endpoints of the Analytics API export.